To learn how its choices about groups, access, customizations, and caps turned out, a company running Claude Enterprise needs a way to measure them. It also has to decide how long data is kept. Measurement and retention are settled together in the fifth and final rollout decision, which is named Visibility and reports on the outcomes of the four decisions made before it.